**Server-managed settings stay within the managed organization**

Server-managed settings, which Owners of a Claude for Teams or Claude for Enterprise organization configure for Claude Code, are delivered only to accounts in that organization. A user who authenticates with a different organization doesn't receive them. This includes a session that authenticates with an API key from the Claude Console, since such a key belongs to the separate Console organization in which it was created.